Any organization calling the Claude API or Google Cloud Vertex AI can vary effort from message to message by sending one beta header, `mid-conversation-output-config-2026-07-01`. The setting lives in `output_config` on a system message. Claude Haiku 5.5, Sonnet 5.5, Sonnet 5.6, Opus 5, Opus 5.5, Opus 5.6, Fable 5.1, Fable 5.2, Mythos 5.1 and Mythos 5.2 accept it, though the list is shorter on some platforms. Claude Platform on AWS, Amazon Bedrock and Microsoft Foundry have the same beta. Its name is per-message `effort`.